"unexpected `tool_use_id` found in `tool_result` blocks" is a 400 error from the Claude Messages API. It means that the result isn't a call's first result and that no async call in `messages` has its `tool_use_id`. Search `messages` for a `tool_use` block with that `id`. If none exists because the ID is wrong, correct it. If none exists because a message thread contains the call, put the late result before any text in the continue request's first message.